**I look after tracking for a few sites and I'm nervous about letting an assistant loose on my containers. What can the Google Tag Manager by Markifact plugin for Claude actually touch, and will it push changes live on its own?**

Going by its listing in the claude.com marketplace, it will not: the listing states, "Every change waits for your approval." The work is done through Markifact's Google Tag Manager MCP, which the Google Tag Manager by Markifact plugin uses. According to the listing, that MCP reviews containers, creates and updates tags, triggers and variables, previews workspaces and publishes versions. It covers both kinds of container named there, web and server. So the plugin can edit and publish as well as review, and the listing places your approval ahead of each change.